**The tanchunsiong sample repositories for Zoom SDK GUI apps**

The GitHub account tanchunsiong hosts the three sample repositories that the Zoom plugin's "SDK Wrappers and GUI Integration" guide links to. `videosdk-windows-dotnet-desktop-framework-quickstart` is the Windows C# sample, `videosdk-linux-qt-quickstart` is the Linux Qt sample, and `videosdk-linux-gtk-quickstart` is the Linux GTK sample. The guide itself is part of the partner-built Zoom plugin in Anthropic's knowledge-work-plugins repository and covers language wrappers and GUI apps for Zoom's SDKs.